**Is there a worked example of getting Claude to answer plain-English questions about my database? I'm not sure where to start.**

Yes. The Claude Cookbook has a Python notebook called "How to make SQL queries with Claude", published March 3, 2024. It shows how to turn a natural language question into a SQL query. You give Claude the database schema (the table with its column names and types) as context along with the question, and Claude writes the query.

The notebook uses the Anthropic Python SDK with the model `claude-opus-5-5`. It creates a small SQLite test database of employees, reads that table's schema, sends the schema and a question to Claude, and then runs the generated query against the test database and prints the rows that come back.